Subtotal: For Brands, a Claude marketplace plugin for verified retail purchases that customers share with a brand, supports looking at individual records as well as broad questions. A user can open a single purchase and see its items, prices and quantities. A user can also view a connection's activity history, which shows when the connection was created, activated or disconnected, and by whom.